In Claude Code versions earlier than v2.1.281, pressing Backspace or Delete with an artifact link selected in the footer dismissed that link. The action behind those keys now has no default binding, and assigning a keystroke to it produces no result. Claude Code still accepts a `keybindings.json` that mentions it as a valid file. The action in question is `footer:dismiss`, in the `Footer` context.